The owner of a security installation business is tempted to email every address on her new prospect list in one afternoon. Some of those addresses were pieced together from a company's usual email format and never confirmed.

The lead-finder skill in Anthropic's Small Business plugin labels such contacts "inferred", meaning constructed from a pattern. According to the skill's output template, sending to inferred addresses at volume is how a domain gets flagged as spam. The template warns that the damage lasts months and that it hits the owner's real customer email too, so her messages to existing clients would suffer along with the outreach.

For that reason the template tells Claude to mark each inferred contact, so the outreach step can treat it differently. Before sending, she can use the label to separate inferred addresses from "verified" ones, which came from a source that confirms them.